**Q: I have a `request-id` from a Claude API response. How do I find its OpenTelemetry span, and why do some request spans have no HTTP status code?**

Search on `anthropic.request.id`, which holds the value of the `request-id` response header. Every span for a request, from the Claude API or the Anthropic SDK, has it along with two other string attributes:

- `http.request.method`, the HTTP method, for example `POST`
- `http.route`, the endpoint's path with placeholders for its path parameters, for example `/v1/sessions/{session_id}`

The status code is in `http.response.status_code`, an int that holds the final response's HTTP status code. For a stream, it is the status code sent with the headers. The attribute is absent when there was no response, which explains the spans that lack it.